A customer service lead reads a printed table before calling a buyer. If a row said zero parts installed, she would tell the buyer nothing went into their product, even though no one has asked them yet.

The `ncr-writeup` skill in Anthropic's Claude for Manufacturing plugin guards against this in the human-readable containment table of a nonconformance report (NCR). The quantity cell is built from `checked`, not from `qty`. A checked location with none on hand says "0 (checked)", and an unchecked one says "not checked" with no number, never "0 parts", because a zero there would be a false statement.

| Location | Suspect qty | Urgency |
|---|---|---|
| Installed at customer | **not checked** | immediate |
| Finished goods | 0 (checked, none on hand) | routine |

She would see "not checked" and know the question is still open.